Claude Opus 4.1 serves as the starting point for every Opus model released before it: to migrate such a model to Claude Opus 5.6, apply the Claude Opus 4.1 changes and checklist from the Claude Opus 5.6 migration guide. Older Sonnet models take a different route. Messages API code on a Sonnet model that predates Claude Sonnet 5 first goes through the Claude Sonnet migration guide.